**Setting starting effort and model behavior for a whole team**

The head of a translation agency circulates a note telling staff which effort level to pick and to begin with the default model. People forget, so she asks IT to build those choices into Claude Desktop.

Claude Desktop v2.110.0 (2026-09-15) added four model keys for managed configuration. `defaultModelEffort` sets the default model effort to `low`, `medium`, `high`, `xhigh` or `max`. `alwaysStartWithDefaultModel` is a boolean for always starting with the default model. The other two concern the model catalog: `modelCatalogEnabled` is a boolean for model catalog metadata, and `modelCatalogUrl` is a string holding the catalog URL.

IT uses those MDM names for plist or registry deployment. In local-file or bootstrap remote configuration, all four sit under `models` with shorter names:

```json
{
  "models": {
    "defaultEffort": "medium",
    "alwaysStartWithDefault": true,
    "catalogEnabled": true,
    "catalogUrl": "<string>"
  }
}
```

The first two values replace her note.